# Which skill-creator Field Answers Which Question?

skill-creator, a plugin in Anthropic's GitHub repository anthropics/claude-plugins-official, builds new skills, improves existing skills and measures skill performance. Its file `skills/skill-creator/references/schemas.md` defines the JSON schemas it uses, among them `evals.json`, `history.json`, `grading.json` and `metrics.json`. This guide points common questions to fields in two of them.

**Questions about versions belong to `history.json`**, which tracks version progression in Improve mode. Check the entries of its `iterations` array.

- To identify a version, read `version` (v0, v1, ...).
- To find what a version was derived from, read `parent`. In the schema's example the baseline v0 has a `parent` of `null`.
- To see a version's pass rate from grading, read `expectation_pass_rate`.
- To see its grading outcome, read `grading_result`, whose value is one of "baseline", "won", "lost" or "tie".
- To learn whether it is the current best version, read `is_current_best`.

**Questions about a single execution belong to `metrics.json`**, the executor agent's output.

- If the concern is whether something went wrong, `errors_encountered` gives the number of errors during execution.
- If the concern is what was produced, `files_created` lists the output files.
- For the number of major execution steps, use `total_steps`.
- For size, pick the right counter. The total character count of the output files is in `output_chars`, and the character count of the transcript is in `transcript_chars`.